A translational scientist worries that her binder might grab the target's close relatives, and she also wonders whether it will recognize the same protein in another species. Section 3 of the dossier template in binder-gauntlet, the miniprotein binder skill in Anthropic's life-sciences GitHub repository, is titled "Specificity and species cross-reactivity." It reports each design against each protein in a panel, giving the confidence and whether a pose forms at all. Rows for paralogs (related proteins) and other off-targets should be low. Rows for orthologs, the target's counterparts in other species, are reported as predicted cross-reactivity, which is wanted or not depending on the use case. The template also requires a caveat: the dossier must state that co-folding confidence separates on-target from off-target only roughly.